The new offline mode of a hiking-map app lives on its own branch. Its author had planned to tell the agent in a message which folder to use, which token to log in with and which branch to switch to.

Those three choices are fields of the `github_repository` resource in Claude Managed Agents (beta header `managed-agents-2026-04-01`). Over raw HTTP, the resource goes in the `resources` array of `POST https://api.anthropic.com/v1/sessions`:

```json
"resources": [
  {
    "type": "github_repository",
    "url": "https://github.com/owner/repo",
    "mount_path": "/workspace/repo",
    "authorization_token": "ghp_...",
    "checkout": { "type": "branch", "name": "feature-branch" }
  }
]
```

`mount_path` decides where the repository is mounted, here `/workspace/repo`. `authorization_token` holds the GitHub token. `checkout` is an object: `"type": "branch"` says that a branch is wanted, and `name` says which one. The hiking-map author replaces `feature-branch` with the name of the offline-mode branch.